A greenhouse-monitoring startup turns sensor readings into plain-language daily reports, using a Go service that calls the Claude API. Its failure handling searches the error text for "404" or "429", and one day a message that merely contains those digits sends a request down the wrong path.

Matching on message strings is the habit to drop. With the Claude API Go SDK, `errors.As` unwraps the returned `err` into an `*anthropic.Error`, the type used for any non-2xx response, and its `StatusCode` field drives the decision:

```go
_, err := client.Messages.New(ctx, params)
if err != nil {
    var apierr *anthropic.Error
    if errors.As(err, &apierr) {
        switch apierr.StatusCode {
        case 404:
            // bad model ID or resource
        case 429:
            // back off and retry
        default:
            // other API error
        }
    }
}
```

One caution applies to the 429 case: a 429 caused by a monthly spend cap is not retryable.